`/events/stream` is a session-level path in Claude Managed Agents (beta) and has no thread-level counterpart with the same suffix. A session streams from `GET /v1/sessions/{id}/events/stream`, while one of its threads streams from `GET /v1/sessions/{sid}/threads/{tid}/stream`. The combined form `/threads/{tid}/events/stream` does not exist. A stream URL with the wrong path, or with the wrong ID in it, is answered with a 404. A request that lacks the managed-agents beta header can get the same 404.